Every open Claude Code session asking for a login at the same moment, right after a computer woke from sleep, was a symptom of a double renewal. Two sessions could renew the shared saved login using the same token, and the result was that the login was revoked. This behavior could occur in Claude Code releases earlier than v2.1.211.